**Three keys that stop plugin updates in Code sessions**

`disableAutoUpdates`, `disableNonessentialTelemetry` and `userPluginMarketplacesEnabled` each stop Claude Code's automatic plugin updates in local Code sessions of Claude Desktop on third-party (3P). One key is enough, and each does something more:

* `disableAutoUpdates` set to `true` also stops Claude Desktop's own updates.
* `disableNonessentialTelemetry` set to `true` also stops product analytics and Claude Code's other nonessential requests to Anthropic.
* `userPluginMarketplacesEnabled` set to `false` also hides every marketplace that the organization didn't provision, and the app stops loading plugins from them.

The Restricted and Locked down profiles each set at least one of the three.